**Do my JSON payloads survive a move from Bedrock to Claude Platform on AWS, or am I rewriting them?**

Look at which Bedrock integration you call. On Claude in Amazon Bedrock (`bedrock-mantle`), the request body is already in Messages API format, so its shape carries over. Four things change:

1. The base URL becomes `aws-external-anthropic.{region}.api.aws`.
2. The SigV4 service name becomes `aws-external-anthropic`.
3. Model IDs change, for example from `anthropic.claude-haiku-4-5` to `claude-haiku-4-5`.
4. The `anthropic-workspace-id` header is added.

On the InvokeModel or Converse API (`bedrock-runtime`), you make the same kinds of change and also rewrite both the request shapes and the response shapes to the Messages API format. That affects the code that reads replies as well as the code that builds payloads.